**Is there a way to hook Claude up to Internet Computer apps?**

Yes. The Claude marketplace carries a listing called Internet Computer, and the integration behind it is named ICP MCP. ICP is the abbreviation for Internet Computer. The listing sums up its purpose in one line: "Ask questions and perform actions across Internet Computer (ICP) apps using your Internet Identity." It connects Claude to two kinds of target, ICP applications and Cloud Engines. Your Internet Identity is what Claude uses when it acts for you, so the integration covers both asking about apps and doing things in them. The listing also sets two limits: an existing app has to enable agent access explicitly, and financial transactions are unsupported.